A Claude Code share link is not a snapshot of the moment of sharing. For cloud sessions and Remote Control sessions alike, recipients see the conversation as it stood when it was shared and also any messages added afterward. New messages keep reaching them until the sharer stops sharing by setting the session's visibility to **Private**.